**Q: Does the `BotDelegate` in the Zoom plugin's Linux example already handle incoming chat messages and commands? I figured a "complete working example" would.**

It doesn't act on them: the chat and command-channel callbacks are empty stubs, meaning overrides with `{}` bodies. In the Linux Video SDK session-join example of the Zoom plugin (anthropics/knowledge-work-plugins), `BotDelegate` stubs three chat callbacks from `IZoomVideoSDKDelegate`: `onChatNewMessageNotify`, `onChatMsgDeleteNotification` and `onChatPrivilegeChanged`. It stubs two command-channel callbacks, `onCommandReceived` and `onCommandChannelConnectResult`.

```cpp
virtual void onCommandReceived(IZoomVideoSDKUser*, const zchar_t*) override {}
virtual void onCommandChannelConnectResult(bool) override {}
virtual void onChatNewMessageNotify(IZoomVideoSDKChatHelper*, IZoomVideoSDKChatMessage*) override {}
```

All three chat callbacks take an `IZoomVideoSDKChatHelper*` first. `onCommandReceived` takes a user pointer and a `const zchar_t*`, and `onCommandChannelConnectResult` takes one `bool`.